**Connect workload** is the Claude Console button that starts the wizard for Workload Identity Federation (WIF). It is on the Workload identity page at `platform.claude.com/keys/workload-identity`. After you click it and select the **Kubernetes** tile, the wizard walks through registering the cluster's issuer, creating an Anthropic service account and creating a federation rule. The values are the same if you send them to the Admin API in place of entering them in the wizard.